**Q: CockroachDB plugin for Claude Code: which MCP tools does it have?**

The CockroachDB plugin provides three core MCP (Model Context Protocol) tools, which are the operations Claude Code can call against a connected CockroachDB cluster:

- execute SQL
- list schemas
- list tables

Together they let you explore the structure of a database, run queries and manage data without leaving your coding session. One prompt suggested in the plugin's marketplace listing for this kind of exploration is "List all tables in my database and describe their schemas". The plugin's DBA agent, skills and safety hooks come alongside these three tools.